What does the model get if an internal tool sends back 12 MiB in one reply? With self-hosted Claude Managed Agents, it gets an error and none of the tool's result. Twelve mebibytes is beyond 8 MiB, the size above which the self-hosted server refuses responses from Model Context Protocol (MCP) servers. This holds for any MCP response over that threshold, and it is the 8 MiB response limit at work.